**Q: Found this in an old config for our Claude integration. Is it still the right way to limit MCP tools?**

```json
"mcp_servers": [{
  "type": "url",
  "url": "https://mcp.example.com/sse",
  "name": "example-mcp",
  "tool_configuration": {"enabled": true, "allowed_tools": ["tool1"]}
}]
```

No. The `tool_configuration` object marks this as the deprecated `mcp-client-2025-04-04` format of the MCP connector, the beta Messages API feature that connects Claude to remote Model Context Protocol servers without a separate MCP client. The documented migration target is the `mcp-client-2025-11-20` beta header. Under that version, tool settings leave the server entry and go into an MCPToolset, which is an object of type `mcp_toolset` in the request's `tools` array. For your snippet, that toolset would name `example-mcp` in `mcp_server_name`, set `default_config.enabled` to `false`, and enable `tool1` in `configs`.